**Checklist, please: an unattended Claude tool runner job that must survive past the context window.**

Threshold compaction covers this, and it needs two things from you on the beta SDK tool runner.

1. In the `context_management` request parameter, add an entry of type `compact_20260112` to the `edits` array.
2. Create the runner with the `compact-2026-01-12` beta. The runner does not add that beta for you.

After that, the API summarizes the conversation when it reaches a token threshold that you can set, and the runner automatically includes the summary in its later requests, so the task keeps going. One limit comes with this setup: a runner whose `context_management` holds the `compact_20260112` entry can't also compact on demand.